**Claude Code content cut shorter than its content limit**

Telemetry content from Claude Code is sometimes truncated before it reaches the length set in `CLAUDE_CODE_OTEL_CONTENT_MAX_LENGTH`. This happens when a lower OpenTelemetry SDK attribute limit is in effect: Claude Code adopts the smaller number so that its `[TRUNCATED ...]` marker still fits within what the SDK allows. The settings to check are `OTEL_ATTRIBUTE_VALUE_LENGTH_LIMIT` and its logrecord and span variants.